**Independent pieces of one larger goal**

Some complex jobs touch a variety of surfaces, and others break into several well-scoped tasks that all serve one goal. Both kinds fit multiagent coordination in Claude Managed Agents (beta). Where the pieces are independent, for instance separate files that each need analysis or multiple sources that each need searching, they can run at the same time while the agent combines what comes back. The name for this fan-out-and-synthesize approach is parallelization.